# Which `text` attribute to read: a decision guide for `initial_events`

The name `text` occurs at several levels of the `initial_events` schema in the `anthropic_beta_deployment` data source, part of the public beta Anthropic Terraform provider. That list reports the events a deployment (a configured instance of an agent) sends to each new session. The string inside each `text` attribute has its own name, so the right path depends on what is wanted.

**If the goal is the system content appended to a session,** read `system_message.content`. It is a list of system content blocks, and it is text-only. Each block has just the attribute `text`, and the string within is called `text`.

**If the goal is the wording of the user message,** read `user_message.content`. This array of content blocks has three block attributes, `document`, `image` and `text`, so text is one option among several. The string inside the `text` block is also named `text`.

**If the goal is a document supplied as plain text,** go through the `document` block to `source.text`. The string there is `data`. The sibling attributes under `source` are `base64`, `file` and `url`.

**If the goal is the grading rubric written as text,** read `user_define_outcome.rubric.text`, where the string is `content`. It can be markdown or plain text, and the grader treats it as freeform text.

```text
initial_events.system_message.content.text.text
initial_events.user_message.content.text.text
initial_events.user_message.content.document.source.text.data
initial_events.user_define_outcome.rubric.text.content
```

The final field name is `text` for the two message blocks, `data` for a plain text document, and `content` for a rubric.